**Q: Could we run two copies of Claude Sonnet 5 in Microsoft Foundry, one per team, and how would our code pick between them?**

Yes. Create two deployments of the model in the Foundry portal under different names. A deployment is the model instance that you call, and custom-named ones let you manage separate configurations, versions, or rate limits. The `model` parameter takes the deployment name, which defaults to the model ID (`claude-sonnet-5`) but need not match it. In Python:

```python
import os
from anthropic import AnthropicFoundry

client = AnthropicFoundry(
    api_key=os.environ.get("ANTHROPIC_FOUNDRY_API_KEY"),
    resource="example-resource",
)

message = client.messages.create(
    model="search-team-sonnet",  # custom deployment name
    max_tokens=1024,
    messages=[{"role": "user", "content": "Hello!"}],
)
```

The other team passes its own deployment's name. Choose names carefully, because a deployment can't be renamed after creation.